When a personal Claude account has closed and the emailed download link is expired or refuses to open, running a new export is not possible. The remedy is to contact Support quickly, and an owner of the person's organization may have to make that contact for them. Timing matters because deletion of the account's data ends any chance of resending this account-closure Claude data export.